The API that carries fine-grained tool streaming is the Messages API, which lists the feature as Available for all models. The feature passes a tool's input to the client as Claude produces it, skipping buffering and JSON validation on the server. A developer uses it by streaming a Messages API request and setting `eager_input_streaming` to `true` on each user-defined tool that needs it. The fragments come through the same streaming events as standard tool use, and they might not form valid JSON.